Opus, Sonnet, Haiku, Fable, and Mythos are the Claude model families with models supported for Messages API streaming:

| Family | Supported models |
|---|---|
| Opus | `claude-opus-5-6`, `claude-opus-5-5`, `claude-opus-5`, `claude-opus-4-8`, `claude-opus-4-7`, `claude-opus-4-6`, `claude-opus-4-5-20251101` |
| Sonnet | `claude-sonnet-5-6`, `claude-sonnet-5-5`, `claude-sonnet-5`, `claude-sonnet-4-6` |
| Haiku | `claude-haiku-5-5`, `claude-haiku-4-5-20251001` |
| Fable | `claude-fable-5-2`, `claude-fable-5-1`, `claude-fable-5` |
| Mythos | `claude-mythos-5-2`, `claude-mythos-5-1`, `claude-mythos-5`, `claude-mythos-preview` |

Streaming here means receiving the response incrementally instead of all at once.